**Q: When a scheduled run of the Claude for Manufacturing plugin starts, how does it know which dashboard to update?**

A: It has to look it up every time, because a scheduled run starts in a fresh session with no memory of earlier runs. The plugin's live-dashboard rules give three steps in order. First, if the `## Dashboards` line on the user's Open work page holds a URL, the skill calls `Artifact` action `read` on it, and a successful read identifies the dashboard. Second, if no URL is stored or it no longer opens, the skill calls `list`, matches the fixed title exactly (such as `<Site>: Operations Command Center`) and writes the URL it finds back to that line. It creates a new dashboard only when both steps find nothing.